**Getting a 400 with `tool_choice` type `any`. I assumed every Claude model accepted it**

I wanted exactly one tool call from the Claude API, so I sent `{"type": "any", "disable_parallel_tool_use": true}`. After I changed models, the request started failing.

**Answer:** Not every model accepts it. The `any` and `tool` types rely on forced tool use (requiring Claude to call a tool), and Claude models without that capability return a 400 error for both types. On such a model, allow at most one call instead by setting `tool_choice` to:

```json
{"type": "auto", "disable_parallel_tool_use": true}
```

The behavior differs in one way: Claude won't make more than one call in a response, but it may answer in plain text with no call, so your code should handle that case.